Seven tools are listed for the Claude marketplace entry that is built on Dremio's Model Context Protocol (MCP) server. Four of the names begin with "Get": `GetFailedJobDetails`, `GetRelevantMetrics`, `GetSchemaOfTable` and `GetTableOrViewLineage`. The other three are `BuildUsageReport`, `RunSqlQuery` and `SemanticSearch`. The entry that names them is Dremio Cloud, whose stated purpose is analyzing and getting insights from lakehouse data.